An IT lead at a publishing house has inherited the company's Claude setup and needs to find out which Connectors exist and what each role can do with them.

The Claude API's beta Organization reference offers three read calls for this:

```
GET /v1/organizations/connectors
GET /v1/organizations/connectors/{connector_id}
GET /v1/organizations/connectors/{connector_id}/rbac_roles
```

The first returns the organization's Connectors with the most recently added at the top, so he sees his predecessor's latest additions first. The second fetches a single Connector once he has its ID. The third answers his access question: for the Connector named in the path, it lists what each of the organization's RBAC Roles grants. To review the whole setup, he lists the Connectors and then calls the `rbac_roles` path for each ID.